**What marks EFS as finished on Amazon Bedrock?**

*My teammate wants to close our rollout ticket for Enterprise Frontier Safeguards because the status in Bedrock flipped to `enabled`. Good enough to close?*

Not on that evidence alone. Amazon Bedrock can display Enterprise Frontier Safeguards (EFS) as `enabled` while the feature isn't operating yet. EFS, which is in beta on Bedrock, goes live once your organization has connected an Amazon S3 bucket that it owns. Make the bucket connection the ticket's closing condition, and leave the ticket open if that step is missing. While no bucket is attached, copies of your prompts and responses sit in AWS-managed storage, which doesn't count as EFS.